# Worked Example: Roles and Consent Points in One MCP Interaction

A user of a chat application asks the assistant to look up an order, and an order service is available over the Model Context Protocol (MCP), version 2026-07-28.

**Identify the parties.** The chat application is the host, the LLM application that initiates connections. A connector within it is the client. The order service is the server, since it provides context and capabilities. JSON-RPC 2.0 messages carry the communication.

**The lookup is a tool.** The server offers a lookup function for the AI model to execute, which makes it a tool. Tools represent arbitrary code execution and must be handled with appropriate caution. Before invoking this or any tool, the host must obtain the user's explicit consent, and the user should understand what the tool does before authorizing it.

**The lookup needs user data.** Running it would expose the user's data to the server. MCP's Data Privacy principle says the host must have explicit user consent before doing that, and user data should be protected with appropriate access controls.

**The server needs one more detail.** If the client offers Elicitation, the server can request additional information from the user.

**Resource data stays put unless the user agrees.** Suppose the server also offers order history as a resource, meaning context and data for the user or the model. The host must not transmit that resource data elsewhere without the user's consent.